Amazon Bedrock has two platform-specific points in the move from Claude Sonnet 5.5 to Claude Sonnet 5.6. First, the `computer_20251124` computer use tool, which Claude Sonnet 5.5 accepts on Bedrock, returns a 400 error on Claude Sonnet 5.6; the `computer_toolset_20260801` toolset takes its place. Second, a response that doesn't match the schema under structured outputs or strict tool use comes back from Bedrock as an error, where Claude Sonnet 5.6 otherwise can return the `schema_enforcement_failed` stop reason.